**Requiring an exact output structure from an Agent Skill**

API responses and data formats are cases where output has to match a fixed shape. An Agent Skill on Claude Platform handles them by stating the requirement firmly and spelling out the whole layout beneath this kind of line:

```markdown
ALWAYS use this exact template structure:
```

For a report, the layout might list a title, an Executive summary, Key findings and Recommendations. This is the strict variant of the template pattern, in which a Skill supplies a template for its output format.